**What's the `yaml-language-server` comment at the top of our environment file? Is it part of the config?** *I inherited an `ant apply` repo.*

It's a YAML comment that points the file to a JSON schema for that kind of Claude API resource. YAML files for `ant apply` (`ant` CLI 1.30.0 or later) can carry it as their first line, and the URL differs by kind. An environment file uses:

```yaml
# yaml-language-server: $schema=https://platform.claude.com/schemas/ant/beta/environment.json
name: review-env
```

A memory store file uses:

```yaml
# yaml-language-server: $schema=https://platform.claude.com/schemas/ant/beta/memory_store.json
name: Review notes
```

Both URLs sit under `schemas/ant/beta/`. The fields below the comment are the request body for that kind's create endpoint.